Examples in anthropic-sdk-ruby are executable scripts, linted and type-checked with everything else. Each has a shebang, a frozen string comment, a `# typed:` sigil (Sorbet's per-file strictness marker) and a relative require:

```ruby
#!/usr/bin/env ruby
# frozen_string_literal: true
# typed: strong

require_relative "../lib/anthropic"
```

Client and streaming examples are `typed: strong`, and tool runner examples are `typed: true`. The other `BaseModel`/`BaseTool` DSL examples (tools, structured output, input schemas) can't type-check today and stay `typed: false` or unsigilled, where Sorbet checks little beyond syntax and constant names.